`seccomp.applyPath` and `seccomp.argv0` are the settings through which an embedder of Anthropic Sandbox Runtime (srt) on Linux can supply its own seccomp helper. A helper built before the release that added the namespace limit, the filter that keeps a sandboxed command from creating user namespaces, imposes no such limit. Nothing reports the gap: no warning appears. The fix given in the srt README is to rebuild the helper from the `vendor/seccomp-src` directory of the release that carries the limit.